**Can the content of a Confluence whiteboard be read over REST?**

What is on a Confluence Cloud whiteboard cannot be read through the REST API, which is why the whiteboard fetch call has no body-format option. The API reference shipped with the confluence plugin in Anthropic's claude-tag-plugins repository lists what remains possible. A caller can create a board by sending `{"spaceId","title","parentId"}` to `POST /api/v2/whiteboards`, fetch or delete it with `GET/DELETE /api/v2/whiteboards/{id}`, walk the tree with `/direct-children`, `/descendants` and `/ancestors`, and check permissions with `/operations`, each appended to the whiteboard's path.